The as-tool example run in anthropics/single-agent-loop-kit was edited once after it finished: the measured results, and the findings drawn from them, were taken out of the write-up and out of `plan/PLAN.md`. Its results, traces, `run.json` files and diff remain as the run produced them. All 84 scored rows were regraded from their traces on 2026-10-09, using the grader as it stood that day, which is stricter about extra writes than the one the run used. Every grade came out the same.